Priya maintains part of the Anthropic SDK for Java and keeps seeing the same mistake in hand-written helper code. She wants reviewers to start catching it and needs to know where to write the rule down.

The place is REVIEW.md in the anthropics/anthropic-sdk-java GitHub repository. That file holds the code review instructions: what a reviewer should report as Important, in addition to functional bugs, and what a reviewer should not report. Priya cannot edit just any part of it, because a generator writes most of the file. Rules for reviewing the repository's hand-written code go in the section headed "This repository's own rules", which has its own report and don't-report lists. A change anywhere else in REVIEW.md belongs in the generator, so her new rule about hand-written code goes under that heading.